**Q: Spreadsheet RFQ, 40 lines, no drawings attached. What does the Claude for Manufacturing intake skill do with it?**

It works with what was sent. The customer-inquiry-intake skill in the Claude for Manufacturing plugin lists this as one of five ways a request for quotation (RFQ) arrives: a spreadsheet of line items with no drawings, where the column headers are the customer's own. The skill gives Claude two instructions for this case. The first is to extract what is there in the spreadsheet. The second is worded as a prohibition: "Do not invent drawings that did not arrive." The intake is meant to reflect the line items the customer supplied, without drawing content added to fill the gap.